A watchlist of regulators, an index of the policy library and a materiality threshold are what the regulatory-legal plugin in Anthropic's claude-for-legal repository sets up on its first run. To get them, the plugin interviews the user: it asks which regulators to follow, links to the folder that holds the policy documents and learns how the user defines "material". The skill that does this setup is the cold-start interview:

```
/regulatory-legal:cold-start-interview
```